Browser support for the Zoom Video SDK UI Toolkit, a prebuilt video UI library for the web, is given as a four-row table in the `ui-toolkit/web` skill of the partner-built Zoom plugin in anthropics/knowledge-work-plugins. According to that skill, the toolkit supports Chrome 78+, Firefox 76+, Safari 14.1+ and Edge 79+.